Data engineer Rafael is already signed in with the gcloud command-line tool, and his company uses Claude on Google Cloud in the Anthropic managed setup. He wants to pull down the files of a skill version using that sign-in.

The Download Skill Version Content endpoint (beta) is reachable on Google Cloud (Anthropic managed) at `claude.googleapis.com`. The URL names the project, the `global` location and the workspace, followed by `invoke` and the usual skills path:

```bash
curl https://claude.googleapis.com/v1/projects/$ANTHROPIC_GOOGLE_CLOUD_PROJECT/locations/global/workspaces/$ANTHROPIC_GOOGLE_CLOUD_WORKSPACE_ID/invoke/v1/skills/$SKILL_ID/versions/$VERSION/content \
    -H 'anthropic-version: 2026-10-21' \
    -H "Authorization: Bearer $(gcloud auth application-default print-access-token)"
```

For authentication, the command runs `gcloud auth application-default print-access-token` and sends the resulting token as a Bearer token. Rafael sets the four variables and receives the skill version's content as a zip archive.